**Q: Our company runs Claude Desktop against its own inference provider. Can Claude work with our GitHub repos in that setup, and where does the data go?**

Yes. When Claude Desktop is deployed on third-party inference (3P), Claude can work with your organization's repositories, issues, pull requests and more through github-mcp-server, GitHub's open-source MCP server. You pick one of two connectors: a remote one that GitHub hosts, or a local one built into the desktop app.

With either connector, the user's device talks to GitHub, and no GitHub data or tokens pass through Anthropic's infrastructure. That does not mean the data stays on the device. Whatever Claude reads from GitHub becomes part of the conversation, and the conversation goes to your inference provider.